Variations & Personalization for Etsy, a plugin in the Claude marketplace, includes one connector and six skills. The connector is Makebox, and it connects to `mcp.makebox.ai`. The skills are `add-personalization`, `add-variations`, `change-option-prices`, `check-options`, `option-photos` and `plan-options`. Between them they set up personalization fields for buyers, add variations such as size or colour, change prices and stock, check options for mistakes, link photos to options and plan how product choices should be arranged on Etsy.